A newsletter tool asks Claude for one subject line per issue and needs the result as a plain string for a database column. Its Python code reads `response.content[0].text`, which assumes that a first block exists and that it holds text.

A Messages API response carries `content` as a list of content blocks, each with a `type`. Selecting by type drops both assumptions:

```python
import anthropic

client = anthropic.Anthropic()

response = client.messages.create(
    model="claude-opus-5-6",
    max_tokens=16000,
    messages=[{
        "role": "user",
        "content": [
            {"type": "text", "text": "Write a subject line for our gardening newsletter."}
        ]
    }],
)

text = next((b.text for b in response.content if b.type == "text"), "")
```

The generator keeps only blocks where `type == "text"`, and `next` takes the first of them. If there is none, the second argument makes the result an empty string. This Claude Python SDK pattern returns the first text block only; to get every text block, loop over `response.content` with the same check.